**After setting a workspace's rate limits, which field names the group?**

*I log the response when I set limits on a workspace through Anthropic's Admin API. My log line prints `group_type`, and since moving to a newer SDK it comes out blank.*

Read `group.type`. Newer SDK and CLI releases send API version `2026-10-21` by default, and on that version rate limit responses nest the value as `type` inside `group` and leave out the flat `group_type` field. No error flags the removal, which explains the blank log entry. The change covers three responses: listing organization rate limits, listing workspace rate limits, and setting a workspace's limits. Only the response changed. The `group_type` query parameter keeps its name, so a Python call such as `client.beta.organization.rate_limits.list(group_type=...)` stays as written.